# Decision guide: what to put in a `tool_result`

On the Claude API's beta Messages endpoint, a `tool_result` block answers a tool call, and its optional `content` is either a string or an array of blocks. The kind of output determines the choice.

| Output of the tool | Form of `content` |
|---|---|
| Text alone | A plain string, or `text` blocks in an array |
| A picture | An `image` block |
| Retrieved passages with a source and title | A `search_result` block |
| A PDF or plain-text document | A `document` block |
| A reference to a tool by name | A `tool_reference` block |
| The state of the caller's browser | A `browser_state` block |

**Choosing `tool_reference`.** This block (`BetaToolReferenceBlockParam`) consists of its `type`, a `tool_name` and an optional `cache_control`. The name has 1 to 256 characters and matches `^[a-zA-Z0-9_-]{1,256}$`.

```json
{"type": "tool_result", "tool_use_id": "lookup_7",
 "content": [{"type": "tool_reference", "tool_name": "create_invoice"}]}
```

**Choosing `browser_state`.** Use it only when the result answers a `tool_use` for a browser toolset member and is not an error, and include no more than one per result. It describes the open tabs, the active tab and the call's side effects, such as opened tabs and download changes. The server turns it into the text that the model reads; the raw fields stay hidden from the model.

**Marking a failure.** Two equivalent signals exist: `is_error: true` and `status: "failed"`. Pick one, since `status` and `is_error` cannot be sent together. Both `failed` and `completed` end the call. A result that has no `status` counts as `completed` unless `is_error` is true.